**Decision guide: retry, sign in again or investigate a failed resume in Claude Desktop**

Several failures to resume a saved session in a Claude Desktop SSH remote session call for another attempt before any investigation. Match what you see to the first action.

**The card is titled `Something went wrong`.** Have the user try again, which brings out the reason. Failures at the first message can also appear under the title `Couldn't start Claude Code on <host>`.

**The message is `A check on the host didn't finish.`** Its details read `Claude Code wasn't started, because a check on the host didn't finish.` Retry first. If the message comes back and the host has a launcher (which Claude Code is started through), check the launcher.

**The message is `Claude Code on <host> had no working credentials`.** Sign-in comes before the retry. The user signs in again on the host, for example to the company sign-in behind the launcher's credential, and then selects **Try again**.

For a Linux or macOS host, `main.log` in the device's logs directory adds evidence. Take the last word of the newest line containing `[SSH] Whether conversations on <host> may be resumed here:`. Before Claude Desktop 18.19841.0, the line contains `[SSH] Whether Claude Code on <host> goes to Amazon Bedrock and is held to it:`.

| Last word | Reading |
| - | - |
| `lost`, `no_claude_code`, `launcher_file_not_told` | The connection dropped, or the host hasn't yet said which Claude Code or launcher it has. The user should try again. |
| `timed_out`, `silence` | The host or the launcher was too slow to answer. |
| `run_failed`, `not_json`, `too_much` | `claude auth status --json` exited with an error or printed something other than its answer. |